An analyst tracking a migration from Claude Enterprise has been emailing staff to ask who has copied over their claude.ai history. Replies are patchy, and the dashboard she built shows no import activity at all.

Claude Desktop on 3P, the desktop app running on a third-party cloud provider, reports this in telemetry. The `desktop_claude_ai_import` event is logged for each claude.ai history import. It's an info-level event, so `otlpDesktopLogLevel` must be set to `info` to receive it, and that is the setting to check when none arrive.

A raw event total can overstate progress, because users can import more than once. She should count distinct users instead. For each wave, that figure sits beside how many users have installed the app, signed in, and are still active in week two.